Rafael maintains an internal helper for a theater's booking office. He found a handy tool server written by someone outside his team, and his plan is to plug it into his Kotlin chatbot and use whatever it returns without looking at it.

His chatbot is a client for the Model Context Protocol (MCP), the open standard through which a client reaches tools hosted on a server. Two security practices for an MCP Kotlin client apply here. First, the client should validate all external responses, which avoids unexpected or unsafe use of the data. Second, it should be cautious with permissions and trust boundaries when using tools.

In Rafael's project, that means checking what comes back from `mcp.callTool` before the rest of the program relies on it, and considering what the outside server's tools are permitted to do before he connects them to the booking office's work.